**What parallel tool use allows when some tools are async**

In the Claude API, parallel tool use refers to Claude calling several tools within a single response. On a model that supports async tools, some of those calls can be async: the application answers them right away with a `tool_result` whose `status` is `running` and delivers the real output later. Only calls to custom tools that the request defines qualify, which excludes server tools and Anthropic-schema client tools such as bash. The application answers the response's other calls in the same message, and the request needs the wait tool (`wait_20261101`) in `tools`.